`_meta.ui.prefersBorder` controls whether the inline content of an MCP App, an interactive interface that appears in a Claude conversation, renders with a border. It takes `true` or `false`. Leaving it unset produces a platform-dependent default: the content is borderless on web and bordered on mobile.

```json
{
  "_meta": {
    "ui": {
      "prefersBorder": false
    }
  }
}
```